**Ctrl+X in Claude Code's agent view**

Ctrl+X in agent view, the Claude Code screen that lists background sessions as rows, changed in version 2.1.208 on July 14, 2026. The shortcut began deleting worktrees whose branch had been renamed, and it never destroyed unpushed commits. When a worktree was kept, the session's row was kept too. The release also made reused worktree names reset to the current base.